Explanatory is a built-in output style in Claude Code. Claude carries out the task the way it does in the Default style and adds short explanations of why it made the choices it made. Each explanation appears in the conversation, before or after the code it concerns, in a block labeled `Insight`. The style fits when you're getting to know a codebase or want the reasoning along with the change.